A Claude user who wants to begin Anthropic's age check without an ID document can, where the option is available, start with a selfie. The third-party provider's technology then estimates how old the person is. An ID may still be requested when more information is needed. This selfie-based method of confirming 18 or over is called facial age estimation.